**Beginner question about data handling: what is the eligibility of the feature where Claude reasons partway through a series of tool calls, and does every model have it?**

The feature is called interleaved thinking. It is eligible for zero data retention, with restrictions that apply to Covered Models, and it is also eligible for HIPAA readiness. The applicable endpoint is `/v1/messages`.

Model coverage is not universal. Interleaved thinking is offered on select models, each with one of two statuses: available or beta. Claude Opus 5.6 on the Claude API is an example of available status. Claude Opus 4.5 and Claude Haiku 4.5 are the beta cases, and they interleave only with the deprecated extended thinking. The supported models also differ from one platform to another.